A product manager at an airline is scoping support features for the Android app. She asks her engineer whether Zoom's kit hands out chat, video and booked call-backs through one call or several, since that affects how they split the tickets.

There are several. According to the Android reference map in the Zoom plugin, part of the GitHub repository anthropics/knowledge-work-plugins, the Zoom Contact Center Android SDK has four service factory methods, the calls used to get a service:

```
getZoomCCChatService()
getZoomCCVideoService()
getZoomCCZVAService()
getZoomCCScheduledCallbackService()
```

Three of these names match core types on the map: `ZoomCCChatService`, `ZoomCCVideoService` and `ZoomCCScheduledCallbackService`. The remaining one, `getZoomCCZVAService()`, has no type of a matching name in the map's core list, so the engineer checks it in the primary reference, https://marketplacefront.zoom.us/sdk/contact/android/index.html.